Sixteen hours instead of 40 is how long new developers at the European neobank bunq needed before contributing meaningful code, a 60% reduction. The figures come from Anthropic's customer story about bunq, which says the shorter ramp-up speeds product delivery throughout the company. The tool credited with the change is Claude Code.